Verifiable React, the todo app sample in Anthropic's anthropics/cwc-workshops repository, defines verification as "runtime observation at the surface". In practice this means running the thing, driving it and reading what it actually shows. The sample separates this work from tests and typechecks, which it regards as CI's job. A verifier, in its view, has a different task: confirming that the real artifact behaves.